**Who "AI Fluency for Scientists (beta)" is for**

Claude Academy's "AI Fluency for Scientists (beta)" is aimed at working scientists in the life sciences. It names three kinds of work in its audience: bench, computational and clinical. Learners need no AI experience to start. The course teaches these scientists to approach their work in an AI-fluent way, mostly through hands-on exercises in Claude.